A language-tutoring app switches among several Claude models, and it occasionally reminds the model partway through a lesson to keep its corrections short. The developer needs to know how to deliver that reminder whichever model is active.

Claude Platform supports mid-conversation system messages, which are `role: "system"` entries inside `messages`, on certain platforms and models. On the platforms that accept them, every model with preserved thinking does, including Claude Opus 5.6, Claude Sonnet 5.6 and Claude Haiku 5.5. Preserved thinking ties Claude's earlier reasoning to the conversation that came before it. For those models on those platforms, the reminder can be a system message added after the newest user message.

When the lesson runs on a model that takes no system messages, put the reminder in a text block in the user message instead.